During a cloud permissions cleanup, an engineer at a recruiting-software company edits several access roles. A week later, some kinds of files have stopped appearing in the company bucket, although Anthropic shows it as healthy and has sent no alert.

With customer-owned storage on the Claude API, a bucket can receive Transcripts and Safety Cases, which have IAM roles (cloud access roles) of their own. When only those roles fail, Anthropic's daily check can pass anyway. The bucket's `status.healthy` field, which records the latest check result, might not change. The organization webhooks (beta) events `external_storage.failed` and `external_storage.recovered` might both be missed.

This case calls for the company's own monitoring. The engineer should watch for Transcripts and Safety Cases objects in the bucket while requests are being sent, and inspect their IAM roles when those objects stop arriving.